Two parts of every request from a homebrewing coach on the Claude API behave differently. The system prompt, full of brewing guidance, never changes. The conversation after it gets longer with each gravity reading the brewer reports. The developer has been moving cache markers by hand on every turn and wants a simpler arrangement.

For a multi-turn agent, prompt caching works as a combination of two mechanisms:

1. One explicit breakpoint, placed on the static system prefix. In this app, that is the brewing guidance.
2. Top-level automatic caching, which covers the conversation tail.

The second half applies where automatic caching is available. The first half depends on the prefix really being static: editing the system prompt, switching models, or adding and removing tools mid-session invalidates the cache.